**Q: How does an MCP connector in the Claude directory get picked for Verified review? I assumed it was a tier I'd choose when I submit.**

The route to Verified runs through escalation by Anthropic. A submitted server is scanned automatically for policy compliance and, by default, approved as a Community connector. From there, Anthropic may escalate listings that are flagged as highly useful to Claude users to Verified review, and that escalation is assessed automatically. Note the word "may": escalation isn't guaranteed for any given listing. If yours is escalated, expect a slower and higher-touch process than the initial approval, with reviewers running a functional test of each tool your server exposes.